**Is there an official Claude app for my Android phone?**

*I've got a new Android phone and I'd like Claude on it as a proper app. Does Anthropic make one, and where would I get it?*

Yes. Anthropic's Claude app for Android devices is called Claude for Android, and you install it from the Play Store. Search there for "Claude by Anthropic," open the app listing, and click "Install" to begin the download. Your phone needs to be running Android 8.0 Oreo or a later version. If the app doesn't turn up in your Play Store, the likely reasons are an unsupported region, an unsupported device, or an Android version that the app doesn't support.